Twice this month, the Sunday-night restocking suggestions for a chain of bike shops never arrived, and the developer finds no session to open for either date. Nothing started, so there seems to be nothing to read.

On Claude Managed Agents (beta header `managed-agents-2026-04-01`), a scheduled deployment fires an agent on a cron schedule and writes a deployment run record for every trigger attempt, including failed ones. A failed run has an `error` whose `type` explains why session creation was rejected. Values include `environment_archived_error`, `agent_archived_error`, `vault_not_found_error`, `vault_archived_error`, `session_rate_limited_error` and `unknown_error`.

The TypeScript SDK, which sets the beta header automatically, can list only the failures:

```typescript
for await (const run of client.beta.deploymentRuns.list({
  deployment_id: deployment.id,
  has_error: true,
})) {
  console.log(run.created_at, run.error?.type, run.error?.message);
}
```

The printed `type` tells the bike-shop developer whether an archived environment, a missing vault or a rate limit blocked each Sunday.